**Pointing the script at the right project**

Beatriz maintains internal tools for an architecture studio. She has run `pip install google-genai` and wants her Python script to convert building-spec passages into numbers using the studio's Google Cloud project, so that relevant passages can later be handed to Claude. She isn't sure how to connect the script to that project.

The Google GenAI SDK does this through its client object. For generating embeddings (numerical representations of a text's meaning) on Vertex AI, the Claude Academy course creates it like this:

```python
from google import genai

client = genai.Client(
    project="YOUR_PROJECT_ID",
    location="global",
    vertexai=True
)
```

Beatriz replaces `YOUR_PROJECT_ID` with the studio's project ID and keeps `location="global"` and `vertexai=True` as shown. With the client in place, she can call `client.models.embed_content` with the model `text-embedding-005` and a passage of text.